**Scopes** is an optional field in the connect form for a Claude Tag Google service-account connector, which is added through the **Custom connector** entry. It holds the Google API scopes that the connector requests, for example `https://www.googleapis.com/auth/drive.readonly`. An admin who leaves the field empty gets a default: the connector requests `https://www.googleapis.com/auth/cloud-platform`. For Google Workspace data, each requested scope must also be listed in the service account's domain-wide delegation entry.